Intermittent 400 errors are filling the logs of an auction-house cataloguing tool. Its handler answers every tool call that was not cleared to run, on the theory that each one needs a human verdict.

The tools use the Claude Managed Agents `auto` permission policy, under which the server may deny a call on its own. Such an event shows `evaluated_permission === 'deny'`, with `evaluation.evaluated_permission.reason_code` set to `'high_risk'` or `'indeterminate'`. Server-denied calls never enter the confirmation flow: the agent has been given an error tool result and the session is still running. Sending a `user.tool_confirmation` for one fails with a 400.

The fix in the TypeScript handler is to narrow the condition to `event.evaluated_permission === 'ask'`. Only events with that value await the client's `'allow'` or `'deny'`. Denied events can be logged through `event.evaluation` and otherwise left unanswered.